Your allow-all server is running at a public `https://` URL, and you want proof that a verdict makes it back to Anthropic. Hand the URL to your Claude Enterprise administrator, who enters it as the Inference hooks endpoint, the address where Anthropic requests verdicts. The administrator then uses **Test connection**, and its result displays what your AI security server answered. Seeing the allow verdict there means one full round trip has succeeded.